**Most features stop at launch review, and a person makes the call**

For the majority of features, a launch review is the only review that Anthropic's product-legal plugin expects, and no deeper assessment follows. When a deeper one is written, choosing among its options falls to someone with authority, while the document itself only frames the choice. Both limits are stated by feature-risk-assessment, the skill in the claude-for-legal repository that writes these assessments, in its list of what it does not do.